What will a workload cost after leaving Claude Haiku 4.5? Multiplying the old token counts by a price gives the wrong answer. The counts rise on Claude Haiku 5.5, and its pricing includes higher prices for long prompts, so the estimate has to be recomputed from both. To get counts that match the new model, run token counting on the prompts with `model` set to the Claude Haiku 5.5 ID:

```json
"model": "claude-haiku-5-5"
```